Henrik's agency wants to charge each client for its Claude usage, and he has drafted a query that adds up token counts from his tracing backend to produce invoices.

The Usage and Cost API is the right tool for accounting; Claude's OpenTelemetry spans are not. The Claude API delivers spans to a Console telemetry destination at least once, so duplicates happen and inflate a total. Spans also go missing: a disabled destination drops them, and so does a trace that his sampler declined to keep. The API disables a destination that redirects, resolves to a private IP, or fails for 24 hours straight.

Henrik can keep a span-based cost view for finding expensive operations, built from one source per request (SERVER spans or `anthropic.model_request` spans), and reconcile it against the Usage and Cost API. Both SDK and API spans are in beta.